Model Revision, in the grades 6–8 science structure of Anthropic's `k12-lesson-plan-creation` skill, has students revise the explanatory model, individual and/or class consensus, to reflect new understanding. Two questions guide it: what does the model now explain that it couldn't before, and what does it still not explain? The skill's science reference treats revision as cumulative, so by the end of the unit the class consensus model should visibly show the progression of understanding across lessons.